**Q: We haven't hooked up any analytics tools yet. Am I right that the performance-report skill in Anthropic's Marketing plugin can't do anything without a connection?**

No, a connection isn't required. The skill, from the knowledge-work-plugins repository, covers three cases. With a marketing analytics tool connected, Claude is told to discover which accounts and platforms are available and then pull performance data automatically. With a product analytics tool connected, Claude is told to pull the data automatically. When nothing is connected, Claude asks you for the metrics with this prompt: "Please paste or share your performance data. I can work with spreadsheets, CSV data, dashboard screenshots described in text, or just the key numbers."